`lesson.json` in Anthropic's `k12-lesson-plan-creation` skill is a single file with two top-level keys. The first, `shared`, is a registry of content that is registered once. The second, `documents`, is an array in which each document is authored as free-form `sections` made of `blocks`. Claude writes the file in the working folder, and on the Word path the render command copies it beside the documents. A filled-in worked example ships with the skill as `references/example_lesson.json`.